Three experimental Claude features are switched on in every call from a garden-design assistant, and one of the three names makes the request fail. Noor Siddiqui has been removing them one at a time and redeploying to find the culprit.

The Claude API's response already names it. Experimental features, or betas, are listed in the `anthropic-beta` header, separated by commas. When a value is rejected, the API returns a `400` error whose message quotes the offending name in backticks:

```json
{
  "type": "error",
  "error": {
    "type": "invalid_request_error",
    "message": "Unexpected value(s) `invalid-beta-name` for the `anthropic-beta` header. Please consult our documentation at platform.claude.com/docs or try again without the header."
  },
  "request_id": "req_011CcnGfC9fELffo2EALu4Wd"
}
```

Noor logs the full `message` and reads the name after "Unexpected value(s)." Being quoted there doesn't prove a misspelling, because a valid beta that her organization can't access is rejected in the same way.